**Step 2 of the Zoom plugin's "User and Meeting Creation Chain"**

The "User and Meeting Creation Chain" is a use case in the Zoom plugin, found at `partner-built/zoom-plugin` in Anthropic's knowledge-work-plugins repository. It creates a Zoom user through the REST API and then schedules a meeting for that user. Step 2, between those two calls, is waiting for the new user to activate. Two ways of waiting appear under that step. Option A is polling, labelled "Simple", which checks the user's status repeatedly. Option B is a webhook, labelled "Production recommended", which listens for Zoom's `user.activated` event.